**Which workspace do I pick for fallback credit on Bedrock?**

*I know the workspace rule from the Claude API. I can't find the equivalent setting on Amazon Bedrock.*

There's none to find. Amazon Bedrock and Claude Models on Google Cloud (Google managed) have no workspaces. On those two platforms, a fallback credit token, which a refusal provides for a retry on another model (beta, header `fallback-credit-2026-07-01`), is bound to your caller identity.

In practice, send the retry with the same credentials that made the refused request. If they differ, you get the wrong-organization error, a 400 `invalid_request_error`. Elsewhere it reads `fallback_credit_token: does not belong to this organization`, while on these two platforms the message ends with `this account`.